A coding-club organizer is preparing twelve donated laptops for a Saturday workshop in which students build a program that repairs broken code on its own. The machines carry a mix of old runtimes, and he needs to know what each must have before the students arrive.

The workshop follows the Claude Agent SDK quickstart, which sets up a project, creates a file with buggy code and runs an agent that fixes it automatically. Its prerequisites are short. A laptop needs one of two runtimes: Node.js 18.14 or later for the TypeScript SDK, or Python 3.10 or later for the Python SDK. Following the quickstart also takes an Anthropic account, and anyone without one has to sign up.

A laptop with Python 3.9 and no Node.js therefore needs an upgrade first, while one with Node.js 18.14 is ready for the TypeScript path even without Python.